**Steps to relocate a Claude Desktop on 3P plugin marketplace without wiping installed plugins?**

This works when the new source holds the same marketplace (the `marketplace.json` catalog of plugins) as the old one. Go in this order:

1. Update every device to Claude Desktop 3.6556.1 or later.
2. In the new source's `marketplace.json`, use the same marketplace `name` and the same plugin names as in the old source.
3. Make one configuration change that both deletes the old `allowedPluginMarketplaces` entry and adds the new entry, with `expectedName` set to that `name` in the same letter case. A marketplace named `acme-internal` needs `expectedName` set to `acme-internal`, not `Acme-Internal`.

Then leave `expectedName` set, because devices that haven't yet loaded the new source depend on it.